**When an end customer needs a separate project for their bucket**

Thirty-three days is the period to check before an end customer's Google Cloud project hosts a bucket that a platform will set on the customer's user profile. Should a different organization, whether another platform's or the customer's own, have kept Enterprise Frontier Safeguards (EFS) buckets there during that time, a separate project is required. Buckets set on a profile are attributed to the platform, and EFS (beta) on Claude Models on Google Cloud (Google managed) limits each project to the EFS buckets of a single organization.